**What a killed `EnvironmentWorker` leaves on disk**

A killed `EnvironmentWorker` never reaches teardown, the step where the self-hosted Claude Managed Agents SDK worker uploads changed memory files and deletes store directories. The store's directory therefore stays under `/mnt/memory/`. It has to be removed before the next session that attaches the same store, since the worker refuses a work item whose mount path is occupied. Any edits in that directory that had not yet synced to Anthropic are lost.